`usage.server_tool_use` on a Claude Managed Agents (beta) session holds counts of server-executed tool requests, kept for pricing.

```json
{
  "server_tool_use": {
    "web_search_requests": 3,
    "web_fetch_requests": 0
  }
}
```

Each web search request is priced into the session's list cost. Web fetch requests have no per-request charge and are not metered, which is why `web_fetch_requests` reads `0`.